A review case can be written without `If-None-Match`, but a review summary or notice cannot, in a customer-held Amazon S3 bucket for Enterprise Frontier Safeguards (EFS) on Claude Platform. Encryption rules are the same for all of them: every write by the review role under `review-cases/*`, `review-summaries/*` or `review-notices/*` must ask for SSE-KMS (`aws:kms`) and give the ARN of the CloudFormation stack's key. Case writes fall under the statement `ReviewWritesCasesNamingTheKey`, and the `If-None-Match` requirement is found in `ReviewCreatesSummariesAndNotices`.